**Parameters of `GET /changes`**

`GET /changes`, the Google Drive API v3 call that fetches changes since a cursor, requires `pageToken`, which holds the cursor. The endpoint reference in the google-drive plugin of `anthropics/claude-tag-plugins` lists eight further parameters: `pageSize`, `includeRemoved`, `restrictToMyDrive`, `spaces`, `driveId`, `includeItemsFromAllDrives`, `supportsAllDrives` and `fields`. The same reference advises passing `fields=` on every Drive request to select exactly the response fields needed, because the default field set is minimal.

```
GET https://www.googleapis.com/drive/v3/changes?pageToken=CURSOR&driveId=DRIVE_ID&includeItemsFromAllDrives=true&supportsAllDrives=true
```